**Q: In the commerce-agents shopping runtime, tool calls wait until the model finishes its whole round before they run, don't they?**

They don't. The `shopping_agent_runtime` package in anthropics/commerce-agents dispatches tool calls eagerly, a behavior named `eager_tool_dispatch`. A call executes the moment its content block closes, while the model is still writing the rest of the round.

For example, if the model emits a tool call and then keeps writing further content in the same round, that call starts executing as soon as its block is complete and runs alongside the remaining output. Eager dispatch is one of the behaviors this Messages API runtime adds to the executor; the calls themselves execute concurrently through `shopping_agent.executor`.